A new customer signs up, and soon your product will make its first Claude API call for them. The record identifying that customer to Anthropic must already exist before any call references it, so signup or onboarding is a common time to create it. Once your code attaches the returned `uprof_` ID to all of that customer's requests, confirm that the ID is actually being sent. The record in question is a user profile, created with `POST /v1/user_profiles`.